The learning-output-style plugin from Anthropic is not an exact copy of the original, unshipped Learning output style. Its difference is that it also incorporates all functionality of the explanatory-output-style plugin. As a result it provides both interactive learning, in which the user contributes code, and educational insights about implementation choices. Anyone who previously used explanatory-output-style keeps all of that functionality and gains the interactive learning features.